**Worked example: one vendor, three offerings, and the Cyber Verification Program**

Consider a hypothetical security vendor that wants to sell three services built on Claude and is looking at Anthropic's Cyber Verification Program (CVP), through which organizations apply to offer certain types of cyber products on Claude. The Claude changelog lists the program's constrained product applications for Enterprise and API account types, under the Safeguards feature and the Security department.

The vendor first sorts its offerings. Two are defensive security tools in which customers use the vendor's interface and can neither direct the model nor view its raw output. Those match CVP's definition of a constrained product. The third would let customers direct the model themselves, so it falls outside that definition. When Anthropic opened constrained applications, applications for unconstrained products weren't available yet, which left the third offering without an application route at that point.

For the first two, the order of steps matters. The vendor can apply in the Verification Portal only once its organization is approved for a CVP tier. After that, it needs two approvals, one per tool, because each service or product an organization offers is approved on its own. The applications are for Defense Access, and both tools fall under the program's data retention requirement for constrained products.